**Q: Is there a Claude plugin for getting a website onto AWS?**

Yes. The Claude marketplace lists a plugin called AWS Amplify, at claude.com/marketplace/plugins/aws-amplify. Its stated purpose is deploying and hosting websites and web apps on AWS with AWS Amplify Gen 3. The listing also says that the plugin covers existing Amplify Gen 2 projects, so a project already built on the earlier generation falls within its scope too. The plugin includes a skill named `aws-amplify`, and the listing page carries an "Add to Claude" link that opens in a new tab.